**Is Claude's server-side fallback generally available yet? I'd like to call it from plain `client.messages.create` in Python.**

Not yet. Server-side fallback, which retries a refused Messages API request on another model within the same call, is still in beta. Every request that uses it has to carry the beta `server-side-fallback-2026-07-01`, including later turns of a conversation. In the Anthropic Python SDK, that means going through `client.beta.messages.create` and passing the name in `betas`:

```python
client = anthropic.Anthropic()

response = client.beta.messages.create(
    model="claude-opus-5-6",
    max_tokens=1024,
    fallbacks="default",
    messages=[{"role": "user", "content": "What makes a password hash slow to crack?"}],
    betas=["server-side-fallback-2026-07-01"],
)
print(response.model)
```

The printed value is the ID of the model that produced the response.